**Quality has leveled off, but cost or latency may have room**

An eval loop that has exhausted its first objective can often still improve something else about the Claude-powered app. Before ending, `/claude-api hillclimb` looks for the measurement with the largest remaining headroom that no round has pursued, and offers it as the new target while earlier gains are protected from regression. The person who chose the original goal must agree, since they may regard the job as finished. If nothing shows obvious room, the loop ends. The candidates for such a switch are the guardrail metrics and perf fields.